**Don't assume the Messages API default effort level**

The default effort level a model has on the Messages API isn't a safe guide to what an agent gets on Claude Managed Agents (beta), because the two might differ. The Managed Agents default comes into play when you move an agent to a new model that takes an effort level and send no level yourself. Make the choice again, with the new model's recommended level as the starting point. The chosen level goes in the `effort` setting of the agent's `model` object.